**Memo to the cloud infrastructure team: what EFS will place in our Google Cloud project**

We plan to offer our end customers Enterprise Frontier Safeguards (EFS) on Claude models on Google Cloud (Google managed). It is a beta feature that Google Cloud marks as Preview. With it, retained prompts and responses are stored in a Cloud Storage bucket inside our own project, which is why we need your help.

**Please answer first.** A yes to any of these sends us to our Anthropic account team before we go further:

- Do we use domain-restricted sharing or VPC Service Controls?
- Does another of our Anthropic organizations already use the project?
- Does anyone want to call a regional endpoint?

**Services to turn on.** Any project that will hold a bucket or an encryption key needs `storage.googleapis.com`, `cloudkms.googleapis.com` and `iam.googleapis.com`, switched on with `gcloud services enable`.

**How the work splits.** We create the buckets, plus an optional key, in Google Cloud. After that we tell Anthropic to use them.

**What the bucket will hold.** The buckets are defined in a `main.tf` that sits beside the `module` folder and declares `module "anthropic_cms"` with `source = "./module/cms-setup"`. It includes this line:

```hcl
contents         = "records_transcripts_cases"
```

Please leave it in place, since it lets us review possible misuse. With that setting the bucket receives three kinds of data:

1. Records, which are encrypted copies of prompts and responses.
2. Safety Cases.
3. Readable text copies of flagged prompts and responses.